Which string identifies the Claude API as the intended recipient, the bare GUID or the `api://` form? A developer of a restaurant menu-allergen tagger on Azure has seen both and plans to try each one until access works.

Guessing is unnecessary. In Workload Identity Federation, the federation rule decides which Microsoft Entra tokens can be exchanged for an Anthropic access token, and its `audience` must equal the token's `aud` claim exactly. The value depends on the token version:

- **v2.0 tokens:** the client ID of the app registration that represents the Claude API audience.
- **v1.0 tokens:** the identifier URI passed as `resource`, for example `api://<APP_ID>`.

Decode a token and copy its `aud` value. For v2.0, the rule contains:

```json
"match": {
  "audience": "<APP_ID>",
  "claims": {
    "oid": "9f8e7d6c-1a2b-3c4d-5e6f-...",
    "tid": "<TENANT_ID>"
  }
}
```

With the audience pinned, the rule rejects tokens that Entra issued for other applications.